**Where the background-deploy run ends**

After the agent's messages about the release note and the deploy scroll by, one more line closes the run. It comes from the client's own code, not from the agent, and it confirms that the turn is over. The Python async tools tutorial client for Claude Managed Agents (beta header `managed-agents-2026-04-01`) produces it on receiving a `session.status_idle` event whose `stop_reason.type` equals `end_turn`. The line reads:

```text
Session idle: end_turn
```